One fourth-grade teacher has a lesson he likes, but his class is spread out. Some students are behind, most are on track, and a few are ahead. He worries that writing separate versions will leave the groups studying different things.

`k12-lesson-differentiation`, a skill in the anthropics/k12-teacher-skills repository, addresses that problem. It takes an existing lesson and adapts it into tiered versions at three levels: below, at and above proficiency level. It also adapts the lesson for specific student needs. The core content is kept consistent across the tiers, which answers his worry about groups drifting onto different material.

Because the skill works from a lesson that already exists, he brings the one he has. It is included with Claude for Teachers, where account holders need no extra install.